**Sandbox allow entries ignored under a managed lock: is action needed?**

Claude Code's warning that sandbox `allowRead` or `allowedDomains` entries are ignored under a managed lock (`allowManagedReadPathsOnly` or `allowManagedDomainsOnly`) doesn't require you to do anything. If you need those paths or domains and the lock comes from your organization's managed settings, ask your administrator to add them there. The administrator's change doesn't remove the warning from `/status` or `claude doctor`: it remains until you also delete the entries from the file the warning names.